**Using math-olympiad**

math-olympiad, Anthropic's Claude Code plugin for competition math, is used by writing an ordinary prompt. Its README shows this example, where `[statement]` stands for the text of the problem:

```
> Solve this IMO problem: [statement]
```

The plugin's skill auto-triggers on terms such as "IMO" (International Mathematical Olympiad), "Putnam", "olympiad" and "verify this proof". The README ends that list with "etc.", so those four are examples rather than the complete set.